The MCP Progressive Disclosure Working Group took its name and form on 2026-09-21. On that date the Model Context Protocol group was renamed from Primitive Grouping to Progressive Disclosure, and it was converted from an Interest Group to a Working Group. Its initial charter had been dated 2026-06-18, about three months before the change.